**Q: I need a debugging tool to show what an agent has saved to a memory store, earlier versions included. Is there a separate IAM action for memories and for version history on Claude Platform on AWS?**

One action handles all of it. `aws-external-anthropic:GetMemoryStore` authorizes reading the store's metadata, every memory in it, and the memory version history:

```text
GET /v1/memory_stores/{id}
GET /v1/memory_stores/{id}/memories
GET /v1/memory_stores/{id}/memories/{id}
GET /v1/memory_stores/{id}/memory_versions
GET /v1/memory_stores/{id}/memory_versions/{id}
```

Your tool's role may already have it. Three managed policies pick up `GetMemoryStore` through their `Get*` wildcards: `AnthropicReadOnlyAccess`, `AnthropicInferenceAccess`, and `AnthropicLimitedAccess`. Attaching any of them also lets that principal read memories and their versions.